A wedding photographer keeps every shoot, client meeting and editing deadline in her Mac calendar app. She would like to ask Claude what is booked for Saturday, add a new consultation, and remove a cancelled session without clicking through the calendar herself.

If the app she uses is Fantastical for Mac, the Fantastical plugin fits this need. It is listed in the Claude marketplace at claude.com/marketplace/plugins/fantastical, where the listing has an "Add to Claude" link. The listing describes what the plugin does in one line: "Read events and tasks, create new items, make basic edits, and delete items from Fantastical for Mac."

Her three wishes match three of those abilities: reading covers Saturday's bookings, creating covers the consultation, and deleting covers the cancelled session. Editing is also included, though the listing limits it to basic edits. Reading applies to tasks as well as events.